**A new grant on every API request**

If your authorization server logs a token exchange for each call Claude makes to your APIs, look at the lifetime you are returning. Claude Tag keeps an access token only when it lasts at least 5 minutes and at most 1 day; a shorter, longer or absent lifetime forces an exchange per request. Inside the range, reuse ends roughly 5 minutes ahead of expiry, or at the halfway point for tokens under 10 minutes. The field that carries this lifetime, in seconds, is `expires_in` in the token endpoint's JSON response.